**`--advisor <model>` in Claude Code (deprecated)**

The `--advisor` flag enables the server-side advisor tool for one Claude Code session. Its value is either a model alias (`fable`, `opus` or `sonnet`) or a full model ID. For that session the flag takes precedence over the `advisorModel` setting. Choosing `fable` requires Fable access.

```bash
claude --advisor opus
```

The advisor is deprecated, and it turns off starting in January 2027, so scripts that pass this flag depend on a feature that is ending.